The openapi-parser and asyncapi-parser skills belong to the Swagger Contract Testing plugin in the Claude marketplace. The openapi-parser skill parses complex OpenAPI specs, while asyncapi-parser parses AsyncAPI 3.x specs. Each one generates Drift test cases from the spec it has parsed, and each is meant to be used whenever the user wants to generate, write or scaffold Drift tests from that kind of spec.